A platform engineer had moved a service to a newer version of its runtime and wanted a fair side-by-side test on new inputs, without leaving build files in the original code.

The `/code-modernization:modernize-verify` command of the Code Modernization plugin has Claude run both the legacy code and the new code on each fresh input, meaning each input that development did not use. For an uplift (a newer version of the same technology), the two sides are the old runtime and the new runtime, and the command sets conditions. Both use the same driver and the same flags. The runs never happen while the test suite is running. The old side is built from a scratch copy of `legacy/$system`, where `$system` is the system's name, and never inside that folder. The command writes nothing in `legacy/`.